The Pixeltable plugin in the Claude marketplace lets users get guidance from its built-in agents, the Pipeline Architect and the Debugger, through plain-language requests. Its listing gives three examples: "design a RAG pipeline for PDF documents", "debug why my computed column returns empty results", and "set up a video search table with embedding indexes". RAG stands for retrieval-augmented generation.